Instructions, the model, and whether Claude is on or off are Claude Tag values that an organization can shield from hand edits. Once the protection is active, a person attempting such a change in either Slack or claude.ai is refused, apart from the exceptions listed in the rules for the feature. Claude Enterprise organizations working with the beta Claude Tag API get this behavior from the organization setting known as Claude Tag read-only mode.